The model selector in the prompt input sets the model for a Claude Code cloud scheduled task, and that model is used on every run. For a Claude Code task whose model offers effort levels, **Effort** in the same selector shows the current level, and you change it by selecting another level. The selector's **Default** option offers no levels. Cloud scheduled tasks in Claude Code, formerly called routines, are in research preview.